**Restoring Claude Fable 5's editing behavior on Claude Fable 5.1**

Developers who want Claude Fable 5.1 to match Claude Fable 5 on small and medium file changes, making targeted edits instead of full rewrites, can get that with two sentences of prompt text:

```text
The number of tokens used to edit files is best minimized, all else being equal. Therefore, when it will not affect the end result, try to surgically edit a file rather than rewrite the entire thing.
```

Either of two locations works for this targeted-edit instruction: the end of the system prompt or the end of the first user message.